A backend developer at a small events company wants one handler to process live media from meetings, webinars and Video SDK sessions, and she wants a skeleton she can reuse for several features.

The partner-built Zoom plugin in anthropics/knowledge-work-plugins has such a skeleton in its RTMS skill, in the AI Integration Patterns file at `skills/rtms/examples/ai-integration.md`. Its JavaScript examples for real-time sentiment analysis, audio recording with gap filling and multi-format transcript output all import `@zoom/rtms` and follow the same order. They ignore every webhook except three start events, create a client, register callbacks, and call `join` last.

```javascript
import rtms from "@zoom/rtms";

const RTMS_EVENTS = ["meeting.rtms_started", "webinar.rtms_started", "session.rtms_started"];

rtms.onWebhookEvent(({ event, payload }) => {
  if (!RTMS_EVENTS.includes(event)) return;

  const client = new rtms.Client();
  // register callbacks here
  client.join(payload);
});
```

She adds her own callbacks between `new rtms.Client()` and `client.join(payload)`.